Priya has joined a platform team whose company gives different groups of engineers different Claude Code configurations. She wants to manage those configurations from a script and needs to know what she can call.

The beta Claude API for organizations has an RBAC Groups resource for Claude Code managed settings. RBAC stands for role-based access control. The resource lives under one path:

```
/v1/organizations/claude_code/managed_settings/rbac_groups
```

It offers four operations:

- **List:** `GET` on the base path shows which groups have settings.
- **Get:** `GET` on `/{rbac_group_id}` reads one group's settings.
- **Set:** `POST` on `/{rbac_group_id}` creates or replaces them.
- **Delete:** `DELETE` on `/{rbac_group_id}` removes them.

Only the list call uses the bare path. Priya's script appends a group's ID to the path for the other three.